**The trust boundary in Claude's bash tool**

A trust boundary is the point at which data from outside a program starts to control what the program does. For the Claude API bash tool (`bash_20250124`), that point is the `command` value inside a `tool_use` block. The tool is a client tool, meaning that Claude names a command and the developer's application runs it. Because the application executes whatever Claude asks for, each requested command has to be handled as untrusted input.

The main defense is the place where the shell lives. The session belongs in an isolated environment, such as a container or a virtual machine, and it should run as the least-privileged user able to complete the work.

Four further controls sit on top of isolation, and they can be ordered by when they act.

*Before a command runs,* validation checks it against an allowlist. An allowlist is preferred to a blocklist because a blocklist misses any command its author did not anticipate. Validation catches obvious mistakes and does not replace isolation.

*While a command runs,* resource limits cap the CPU, memory and disk available to the shell process. `ulimit` is one way to set them.

*For every command,* a log captures both the command and its output, which lets someone audit later what was executed.

*Before output goes back,* credentials and other secrets are redacted, so that they are absent from the `tool_result` that Claude receives.